The pre-positioning analysis is what the `policy-diff` skill (regulatory-legal plugin, Anthropic's claude-for-legal repository) has Claude produce for an ANPR, an advance notice of proposed rulemaking, or an RFI, a request for information. It names the policies that will likely need to change once a final rule issues, not today. It flags whether any of the issue areas intersect with the company's practice in a way that warrants a comment letter. It also notes the comment deadline and the team's comment-decision owner, taken from `~/.claude/plugins/config/claude-for-legal/regulatory-legal/CLAUDE.md`.